**A short glossary for Enterprise Frontier Safeguards on Google Cloud's Agent Platform**

**Enterprise Frontier Safeguards (EFS).** This feature is in beta. On Agent Platform, the prompts and responses that it covers are copied in encrypted form to storage in the customer's Google Cloud project.

**Bucket.** A Cloud Storage bucket is where those encrypted copies are held. The customer sets it with the data controls API.

**Key.** A Cloud KMS key can be set through the same API, and doing so is optional.

**Data controls API.** This beta API sets a project's keys and buckets. It belongs to the Claude API.

**Opt-in.** EFS leaves a configured bucket unused until the customer opts the project in, following the setup guide from the Anthropic account team.

**Old key or bucket.** A resource whose setting was replaced, removed or turned off is still needed by Anthropic for the data already stored. The customer keeps it working in Google Cloud and leaves the granted access in place.

**`retired_keys`, `retired_buckets`, `expires_at`.** These data controls fields list the resources that EFS no longer uses for new data and the time until which each must be kept. Developers who use the C# or Go SDK read them as `RetiredKeys`, `RetiredBuckets` and `ExpiresAt`.

**Protected health information (PHI).** Traffic that includes PHI must never be sent through EFS.

**Access Transparency.** Its coverage does not extend to a customer's requests to Claude Models on Google Cloud (Google managed).